**Scopes on an Admin API key after the creator's role is lowered**

Scopes, such as `read:members` or `write:rbac_groups`, determine which Admin API endpoints a key may call in a Claude Enterprise organization. They do not follow the role of the person who created the key. When that person is downgraded, every key they made remains active and holds exactly the scopes it had originally, because Admin API keys belong to the organization rather than to a user.